Which field identifies the level that supplied a setting depends on the level, in the `sources` of the Claude Tag API (beta, Claude Enterprise only). The same channel under another Enterprise Grid workspace is identified by `slack`, containing Slack's own `workspace_id` and `channel_id`, under the type `slack_grid_channel`. The channel itself and a code channel's parent (the channel it was started from) are identified by `slack_channel_id`, under `slack_channel` and `slack_parent_channel`. The workspace, or settings stored on its Grid, is identified by `slack_workspace_id` under `slack_workspace`, as in `{"type": "slack_workspace", "slack_workspace_id": "slws_011CZkZnWa7xPc3uJfZe5LgT"}`. None of these fields is ever `null`.